`SRT_PROXY_REPORT_RSS_MS` is a diagnostic environment variable for `srt-proxy`, the standalone HTTP proxy in Anthropic's Sandbox Runtime (srt). When it is set to a positive integer N, the proxy writes its resident set size to stderr every N milliseconds, in a line of this form:

```
srt-proxy rss <bytes>
```

It exists for hosts that cannot read another process's memory use. Separately, the `--debug` flag makes the proxy log to stderr.